Five hex colors (#E9ECEC, #C9D2D4, #8C9A9E, #44545B, #11171B), a named font (Alumni Sans SC), and button hovers set to `transition: all 160ms ease out` leave Claude Sonnet 5 little to fill in with its default visual style. The same example landing-page brief asks for a consistent 4px radius on media frames, inputs, buttons, and cards, and sequences the page from hero to benefit grid to ingredients section to CTA. Writing values at this level of detail is called specifying a concrete alternative, and it works because Claude Sonnet 5 follows explicit specs precisely.